**Q: We'd like our finance and research teams to have Cowork first, without handing it to the entire company. The admin page only seems to have a single on/off switch. Is it all or nothing?**

The switch you found, **Enable for your organization** in **Organization settings > Cowork**, is indeed organization-wide on both Team and Enterprise plans, so it can't single out a team. Enterprise plans have a second tool for this: groups and custom roles, which let you enable Claude Cowork for specific teams. If you're on Enterprise, that's how to give Cowork to finance and research in particular, instead of relying on the toggle.